**Matching guidance to the package Claude Code is working in**

While Claude Code works on a frontend file under `packages/web/`, component conventions are the useful guidance, and under `packages/api/` the API's testing patterns are. Placing each skill in the matching package makes both available where they apply: component-patterns at `packages/web/.claude/skills/component-patterns/` and api-testing at `packages/api/.claude/skills/api-testing/`. Claude is able to load the skill belonging to the package whose file it is working on. These are per-directory skills.